ZDR, short for zero data retention, applies to Claude Messages API requests regardless of the speed setting. Fast mode, enabled with `speed: "fast"` for up to 2.5x higher output tokens per second, is ZDR eligible. The reason lies in how the feature is built: it uses the same Messages API endpoint as standard requests and runs inference faster. Fast and standard requests are therefore treated alike for ZDR. One qualification remains, which is that restrictions apply to Covered Models.